After adding a filter that trims stored history, the team behind an invoice-matching agent sees 400 errors from the Claude API when tool results go back. The filter touches the blocks that carry Claude's reasoning, `thinking` and `redacted_thinking`, and each kind of change has its own outcome.

Editing blocks in a run of thinking blocks, reordering them, or removing only some of them returns a 400 error. Keeping `thinking` while discarding `redacted_thinking` leaves the turn incomplete, and that can produce a 400 error too.

One engineer proposes deleting all thinking blocks. That costs Claude the reasoning that led to the tool call, even in cases where no error appears. The filter should leave the assistant message of a running tool loop alone. When the message is returned unchanged, Claude continues from its reasoning.